A library catalog assistant was first written with a loop that handles one tool request per turn. To match that loop, the developer set `disable_parallel_tool_use: true`. He now wants Claude to check many branches' holdings from a script.

Programmatic tool calling on the Claude API does that job. Claude writes code that calls your tools in a code execution container, with tool version `code_execution_20260120` or later, which cuts round trips through the model. The feature does not support `disable_parallel_tool_use: true`, so the old parallel tool use setting has to go.

The loop should be updated as well. A paused response has `stop_reason: "tool_use"` and `tool_use` blocks whose `caller` names a code execution version. The app replies with one `user` message containing a `tool_result` for every pending programmatic call.